Several controls affect how much tool output a Claude Code transcript shows. For a single session, the `--verbose` flag outranks both settings keys involved. With neither that flag nor a starting view configured, Claude Code follows the `verbose` setting and the most recent `/focus` choice, which is the default arrangement. To fix a starting view that wins over `verbose` and the sticky `/focus` selection alike, set `viewMode` in a user, project, local or managed settings file.

```json
{
  "viewMode": "default"
}
```